**Confirming the schema**

The clinical-note-extract skill, in the healthcare plugin of Anthropic's anthropics/healthcare repository, ends its schema-definition step with an instruction to Claude. Once the user's request has been turned into an extraction schema, meaning the set of variables to pull from clinical notes, Claude is told to echo that schema back as a table and confirm it. Only after confirmation does the skill proceed to Step 2, which executes against the schema.